**My manager calls Claude Tag "a chatbot that posts messages." Can it produce anything besides text replies?**

Yes. Claude Tag answers in whichever form suits the task, and a thread message is one of five:

- A reply in the thread, the same as any teammate's.
- A file or chart attached to the thread, with a note on the sources behind it.
- An interactive page that anyone with access to the channel can open.
- Something Claude keeps current, meaning any of these outputs updated in place over time.
- Work done in a connected tool, such as a pull request opened, a ticket filed, or a record updated, with the result posted back in the thread.

The last form depends on an admin having connected that tool to the channel.